**Where do the "How is Claude doing?" ratings end up in Claude Code's OTel data?**

They're in the `claude_code.feedback_survey` event, which Claude Code logs when a session quality survey is shown or answered. Two attributes get you to the ratings.

`survey_type` identifies the survey that produced the event, and the value `"session"` corresponds to the "How is Claude doing?" rating prompt. `response` contains what the user selected, and it is found on `responded` events. So filter for `survey_type` equal to `"session"` and `event_type` equal to `"responded"`, then read `response`.